Skipping the `max_tokens: 0` pre-warm is the right call for several kinds of prompt prefix in Claude API prompt caching. A prefix that is small, or below the cacheable minimum, has a negligible cold-write penalty. A prefix that varies per request or per user offers nothing shared to warm. Warming many distinct prefixes speculatively costs a ~1.25× write for each, and the total can exceed the value of the latency saved.